**Q: Claude Tag's request reached our host without any identity token attached. I thought federated tokens were automatic?**

They are issued only under specific conditions. When a request from Claude's sandbox needs one of your systems, Agent Proxy, the component that forwards those requests, matches it by destination to a federated connection that applies to the Slack channel. Until an admin connects the system in **Federated agent access** and applies the connection to that channel, nothing matches and no token is issued for Claude's requests. There is a second cause to check: if an allowed domain covers the same host, the request can go out with no token. Confirm that the connection applies to the channel, then look for an allowed domain that overlaps the host.